Running an unedited cURL sample can send your credential to Anthropic when you meant to call your own self-hosted Claude Managed Agents server. The cause is the host written in the sample, `https://api.anthropic.com`. To keep the credential going to your server, point the client there and edit each sample before you run it, swapping that host for `$ANTHROPIC_BASE_URL`.